**Q: How much does the `format` setting matter when self-hosted Claude Managed Agents sends model calls to a gateway we run ourselves?**

It decides which features you keep. With `inference.provider` set to `gateway` and the `anthropic-messages` format, `web_search` and `web_fetch` are available once web tools are on, and the server accepts fast mode by default for Claude Fable 5.2, Claude Opus 5.5 and Claude Opus 5.

In any other format, agents run without both web tools and no error appears. Fast mode is also off unless you set `fast_supported` to `true` in the entry of a model that your provider serves in fast mode.

One rule applies to every format: leave out `async_tools` when creating a session. The field is `asyncTools` in Java and PHP, and `AsyncTools` in C# and Go.